**Which field in a Compliance API transcript response should I alert on to catch an unusable encryption key?**

No field or distinct message announces it. When a customer-managed encryption key can't decrypt a local session's content, the messages endpoint returns the 503 "Captured content is temporarily unavailable. Try again shortly.", which is word for word what a transient failure returns. Watching for `not_captured` won't help either, because an unusable key is never reported that way.

Alert on repetition instead. The only signal is that this 503 keeps recurring on the messages endpoint for an organization that uses a customer-managed key. Once you see that pattern, treat the error as persistent: stop walking that organization's transcripts, then look up the key's status in your key management service.